**The `content` array in a custom tool result**

`content` is the array of blocks that a Claude Agent SDK custom tool handler returns when Claude calls the tool. It accepts five block types: `text`, `image`, `audio`, `resource`, and `resource_link`. One response can mix them, for example a `text` block next to an `image` block. Accepted doesn't mean delivered identically in each language: the TypeScript SDK saves `audio` blocks to disk and gives Claude the path, while the Python SDK drops them and logs a warning.